**A cleaner screen for recorded tutorials**

Jonah records coding tutorials and streams live on weekends. Whenever Claude Code's interface shows his email address and organization name, he covers them with a colored box in his video editor. That costs time on recordings and cannot be done afterwards for a live stream.

Claude Code offers the `IS_DEMO` environment variable for this case. Version 2.1.0, released January 7, 2026, added it to hide the email and organization from the UI, and called it useful for streaming or recording sessions.

Jonah sets `IS_DEMO` in the terminal environment that he uses for filming and then launches Claude Code from there. The variable was described as hiding two items, email and organization, so those are the boxes he can stop drawing. Running `claude --version` before going live confirms that his install is 2.1.0 or later.